**Where new Sealed Safety Data goes after a workspace leaves EFS**

Anthropic-managed storage receives a workspace's new Sealed Safety Data after the workspace comes off Enterprise Frontier Safeguards (EFS, beta) and stops sending that data to a customer-owned Amazon S3 bucket. The exception is a workspace that returns to Legacy Zero Data Retention (ZDR). The switch is delayed: as with attaching a bucket, detaching one isn't immediate. In the Admin API, the setting that causes this exit from EFS is the workspace field `inference_data_privacy.safeguards_storage` with its type changed to `internal`, written `{"type": "internal"}`.